A cleanup script at a real-estate listings company tries to remove an old AWS KMS key from Claude Platform on AWS, and the request is rejected. Its author also worries that a successful call would switch the key off in KMS and break other systems.

The encryption key actions, `RegisterKey`, `GetKey`, `ListKeys`, `UpdateKey` and `DisableKey`, work only on customer-managed encryption key (CMEK) registrations. A registration is the organization's record that a given KMS key ARN is registered. None of these actions creates, modifies or disables the key inside AWS KMS.

Despite its name, `DisableKey` (`DELETE /v1/organizations/external_keys/{id}`) just removes the registration. Claude Platform on AWS refuses that removal for as long as any workspace uses the key, so the script should run it only once no workspace does.